Email notifications for risk detection in self-hosted Claude Managed Agents require a mail server, which you connect to your server once. After that, the team is notified of two events: a daily check finding new high-risk sessions, and a daily check pausing an agent. Risk detection is the feature in which Claude Haiku 5.5 reviews agent sessions for risky behavior, and setting up email for it is a recommended practice.